The identity team at Hannah's company gives her a client ID, a client secret and a callback port for signing in to a remote tool. She already has the tool's connection details as JSON and wants Claude Code to use these credentials.

`claude mcp add-json`, the Claude Code command that adds an MCP server from a JSON configuration, handles an HTTP server with pre-configured OAuth credentials:

```bash
claude mcp add-json my-server '{"type":"http","url":"https://mcp.example.com/mcp","oauth":{"clientId":"your-client-id","callbackPort":8080}}' --client-secret
```

The `oauth` object inside the JSON carries `clientId` and `callbackPort`, here 8080. The `--client-secret` flag follows the JSON, outside the quotes. Hannah replaces `your-client-id`, the URL and the port with her own values. The JSON has to be properly escaped in her shell and conform to the MCP server configuration schema. Afterward, `claude mcp get my-server` verifies that the server was added.